**`/goal` check-in limit for idle sessions**

`/goal` in Claude Code received a cap on its check-ins in version 2.1.246, released on August 25, 2026. From that version, an idle session started no more than three check-ins per goal on long-running background work. The count was not permanent: when the user sent their next message, the session was allowed three more check-ins.